**Just edited our destination to include the staging workspace, fired a request ten seconds later, and saw nothing in the tracing tool. Broken?**

Probably not yet. After an OpenTelemetry destination starts covering a workspace, Claude API spans from that workspace can take up to a minute to arrive, so ten seconds is too early to judge.

If nothing shows after that minute, confirm the requirement for export: the workspace needs a destination that covers it and is enabled. A disabled destination receives no spans, and the **Delivery** column in the Claude Console shows **Disabled** for it. Check your request too, since the API emits no span when its `traceparent` header has the sampled flag off.